**The reply tool as a status report in Claude Code channels**

A reply tool is a standard MCP tool that a Claude Code channel server exposes so that Claude can send messages back, and it also provides the way to confirm delivery. Claude Code doesn't acknowledge the notifications that a channel pushes into a session. The server should therefore record the state of each event itself and let Claude call the reply tool to report status. Channels, the MCP servers that push outside events into Claude Code, are in research preview.